# Reading a Minimal Anthropic Provider Configuration Line by Line

The file below is a root-module starting point for using the Anthropic Terraform provider with the Claude API.

```hcl
terraform {
  required_providers {
    anthropic = {
      source  = "anthropics/anthropic"
      version = "~> 0.3.0" # replace with the newest minor version on the Registry
    }
  }
}

variable "organization_id" {
  type = string
}

provider "anthropic" {
  organization_id = var.organization_id
}
```

`source` is the provider's address on the Terraform Registry. `anthropics/anthropic`, developed in the GitHub repository `anthropics/terraform-provider-anthropic`, is the sole official one. The spelling deserves a careful look, since whatever provider is installed runs with your credentials and a similarly named one should not be accepted.

`version` constrains which releases Terraform may install. The provider is in beta and breaking changes are expected. Look up the newest minor version on the Registry and put it in place of the `0.3.0` shown here.

The `variable` block exists because the provider takes `organization_id` from its own block only. Declaring a variable lets you supply the value from outside, by exporting `TF_VAR_organization_id`.

The `provider` block passes that variable along. Its value is your organization's UUID. Copy it from the Organization settings page in the Claude Console, or log in with the Anthropic CLI and read it from `ant auth status`.

Two requirements are not visible in this file. Terraform itself should be version 1.11 or later, because write-only secrets depend on it, and `.terraform.lock.hcl` belongs in version control next to the configuration.